Encryption may not be the only change when an organization attaches its own key for certain stored Claude data. A second capability can switch on as a side effect, reaching either a single workspace or the entire organization. An administrator planning for customer-managed encryption keys (CMEK), which the customer creates and controls in its own cloud key service, should count this among the commitments. The capability that can be turned on is Access Transparency.